Ellen remembers seeing a reminder about hooking up her agency's central login while she was setting up Claude for Government. Now she can't find it among the checks at **Settings > Readiness** in the tenant admin portal, and she wonders whether its absence means the job is done.

The reminder was the readiness check **Connect single sign-on**, and it shows only on the Finish step of the setup wizard. Not seeing it on the Readiness page therefore tells her nothing about whether single sign-on is connected.

The consequence of leaving it undone is broad. Until single sign-on is connected, only Primary Owners and tenant administrators can sign in, and they do so by emailed link. As a tenant administrator, Ellen makes the connection under **Single sign-on**.